**Which query parameters does the claude.ai/code URL accept?**

*Need the list for pre-filling a Claude Code cloud session. Any short forms?*

There are three, and two of them have aliases:

- `prompt` holds the text to place in the input box. `q` works as an alias.
- `repositories` takes a comma-separated list of `owner/repo` slugs to preselect, such as `acme/webapp`. `repo` works as an alias.
- `environment` takes the name or the ID of the environment to preselect.

Because `repositories` is a list, one link can preselect several repositories for a single session. Attach the parameters to the claude.ai/code URL and URL-encode every value you pass.